**What stays fixed and what moves in a Claude Code deployment on Google Cloud**

Anthropic's October 27, 2026 article on claude.com, "Manage costs and demonstrate ROI for Claude Code on Google Cloud," describes some parts of cost management as steady and others as subject to change. Its framework has three levers: control (guardrails that guide usage without over-restricting access), track (granular oversight of spend), and prove (identifying the value obtained and where it comes from).

| Element | Steady or changing | What the article says |
|---|---|---|
| The control → track → prove framework | Steady | It is a stable starting point for measuring every aspect and outcome of a Claude Code deployment. |
| Initial governance settings | Changing | Reasonable defaults come first and are refined later by role and team. |
| How organizations use Claude Code on Google Cloud | Changing | Usage is expected to evolve. |
| The value derived from that usage | Changing | It is expected to evolve as well. |

Three examples illustrate the initial settings: a spend cap that covers the whole organization, a default model, and a model allowlist. They are offered as places to start. The trigger for revising them is usage data, and the article describes this cycle of setting defaults and refining them as a continuous loop.

For the last two rows the article gives a single cause. Work delegated to Claude keeps getting deeper and more diverse, both in amount and in type, and the article expects usage patterns and value to shift as that continues. Pricing for Claude on Google Cloud is consumption-based, so the bill reflects how much developers are using it.